Claude refuses the sign-in right after a member approves access to a ferry operator's timetable MCP server. The operator had published split metadata, which edits the OAuth discovery documents so that Claude Enterprise goes through an MCP tunnel, and the redirect after sign-in still carries the old internal name in `iss`.

Split metadata changes `issuer` to the tunnel hostname of the authorization server's route, such as `https://auth.abc123.tunnel.anthropic.com`. Any `iss` value (RFC 9207) in the redirect must match that new `issuer` exactly, or Claude rejects the sign-in. Two further checks follow from the change. If the authorization server puts `issuer` in its tokens, the MCP server must accept both the old and the new value. Every other application that validates `issuer` also needs checking. For a server that adds its own issuer to the redirect, as Keycloak does, the **Tunnel OAuth configuration** connector setting is the fitting method.